A backend engineer is writing validation code for the arguments that arrive when a model asks to read the structure of a web page. He needs to know which fields to expect and whether any of them is mandatory.

For the `read_page` tool of the browser toolset in the Claude Platform's beta Messages API, the input has four parameters: `depth`, `filter`, `ref` and `tab_id`. All four are optional, and each may be null, so his validator should accept an empty object as well as explicit nulls. `depth` is a number setting the maximum tree depth, `filter` chooses which elements to include, `ref` names an element to read a subtree from, and `tab_id` names the tab. An input that uses every field looks like this:

```json
{
  "depth": 10,
  "filter": "interactive",
  "ref": "ref_7",
  "tab_id": null
}
```